**Should I start hand-editing trust policies in the setup file? Several EFS checks fail, led by "Anthropic could not assume the verify role".**

Hold off, because the file may be fine. With customer-owned Amazon S3 storage for Enterprise Frontier Safeguards (EFS, in beta), a single AWS organization policy that refuses Anthropic can cause every failed check in **Test setup**, and in that case the setup files need no change.

If your roles don't have fixed names, or this bucket has passed before, work in order. Confirm that the AWS setup completed with the **Connect storage** dialog's file or values, in the account and region you entered. Confirm that you ran the dialog's command exactly as shown. If both are clean, check for a blocking policy. If you changed the bucket name in the command, tell your Anthropic account team.